**Q: We tuned effort levels carefully on Claude Mythos 5. I'd like to reuse those results and our prompts as they are for Claude Mythos 5.2. Reasonable?**

Redo the measurements instead. A migration to Claude Mythos 5.2 includes running your effort sweep again, meaning you compare levels of the effort parameter, which controls how deeply the model thinks. Record fresh baselines for cost and latency too. The prices alone have changed, from $10 and $50 USD per million input and output tokens on Claude Mythos 5 to $8 and $40.

Review what you carry over as well. Check system prompts, skills and other instructions against Anthropic's guidance on prompts and harnesses designed for earlier models.